A high school teacher named Devon wants help picking a summer trip, and his first draft of a message to the Claude app reads only "Where should I go?" It names no places, no dates and no priorities.

For a useful travel comparison spreadsheet, Claude should be told three things: which destinations are under consideration, when the trip takes place, and what matters most to the traveler. The request should also ask for the dimensions to compare, such as culture, costs, activities, food, relaxation and ideal trip length. Devon rewrites his message this way:

"I'm planning a June vacation leaving from San Francisco, and I'm deciding between Lisbon, Kyoto, and Oaxaca. Food and cost matter most to me. Can you research these places and create a comparison spreadsheet covering culture, costs, activities, food, relaxation, and ideal trip length?"